Compaction in Claude Code, Anthropic's agentic coding tool, treats files differently as of version 2.1.333. Three kinds of content are no longer re-attached once a conversation has been compacted: uploaded files, downloads and saved tool results. They are not out of reach, because Claude can read them again when it needs them.